A year into an arbitration, a senior counsel is asked who first brought the case in and whether documents were being preserved from the start. For a matter opened with the `/matter-intake` skill in the litigation-legal plugin (anthropics/claude-for-legal), the answer is in `matters/[slug]/history.md`, where the slug is the matter's short identifier.

The skill seeds this file with the intake as entry zero, using this template:

```markdown
# History: [Matter Name]

Append-only event log. Most recent at top.

---

## [YYYY-MM-DD] — Matter opened

[Source, who brought it in, initial triage summary, outside counsel assigned, legal hold issued yes/no.]
```

The file becomes the matter's event record. Because it is append-only with the most recent entry at the top, the dated "Matter opened" entry is the one at the bottom.